Arjun leads a four-person backend team. He wants anyone on it to ask Claude for a fix or an explanation by writing a comment on an issue or pull request, without leaving GitHub.

The Claude Code GitHub Action handles this in interactive mode, which it selects when the workflow has no `prompt` input. With the Claude GitHub App installed and an `ANTHROPIC_API_KEY` secret added, Arjun puts this file in `.github/workflows/`:

```yaml
name: Claude Code
on:
  issue_comment:
    types: [created]
  pull_request_review_comment:
    types: [created]
jobs:
  claude:
    if: contains(github.event.comment.body, '@claude')
    runs-on: ubuntu-latest
    permissions:
      contents: write
      pull-requests: write
      issues: write
      id-token: write
      actions: read
    steps:
      - uses: actions/checkout@v6
        with:
          fetch-depth: 1
      - uses: anthropics/claude-code-action@v1
        with:
          anthropic_api_key: ${{ secrets.ANTHROPIC_API_KEY }}
```

Claude now responds when a teammate with write access mentions `@claude` in an issue or PR comment. It replies in a comment on the same thread and updates it as it works.